A furniture retailer generates product descriptions with one lead agent and several helpers. Halfway through, a sofa line is discontinued, and the developer wants to shelve the helper still writing about it.

In a Claude Managed Agents multiagent session (beta), each helper is a subagent with its own thread, a context-isolated event stream. A thread can be archived only when it is idle. This one is running, so it needs a `user.interrupt` first, aimed at it by ID. With the Python SDK:

```python
client.beta.sessions.events.send(
    session.id,
    events=[{"type": "user.interrupt", "session_thread_id": sofa_thread_id}],
)
```

Once the thread is idle, archive it. Keep `session_thread_id` in the event, because without it every non-archived thread is interrupted, the primary included.

Threads that belong to a dynamic workflow run behave differently: such a thread can't be archived while its run is open.